Staging and production need different federation values, but they do not need different builds. Give each environment its own `ANTHROPIC_FEDERATION_RULE_ID`, `ANTHROPIC_ORGANIZATION_ID`, `ANTHROPIC_SERVICE_ACCOUNT_ID`, `ANTHROPIC_WORKSPACE_ID`, and `ANTHROPIC_IDENTITY_TOKEN_FILE`, and deploy the same container image to both. The code passes nothing to the client, which finds credentials in environment variables or the active profile. In the Anthropic Python SDK:

```python
from anthropic import Anthropic

client = Anthropic()
```

This zero-argument form is what Anthropic recommends for production use of Workload Identity Federation with the Claude API.